**Q: What keeps our pricing history or a competitor's name from leaking into a quote request email drafted by Claude for Manufacturing?**

The `supplier-quote-request` skill applies the outbound document check from `shared/secret-config.md` to every supplier email. It is the same check used on the RFQ (request for quote) package. Claude is told to read each draft block alone and reject it if it holds any of these:

- another supplier's name
- any unit price, PO number or total from purchase-order history
- a target price
- any rate from an `MFG_*` variable or the plant profile
- anything about other bids

Drafts labelled HELD, meaning something still blocks them from being ready, go through this check too.